A financial analyst keeps updating an Agent Skill he wrote long ago to teach Claude a technique, and he suspects newer models may manage without it. Anthropic's second important use of evals addresses this: knowing when general model capabilities have outgrown a skill. Evals are the tests, written with skill-creator's help, that check Claude's output for a given prompt. The use applies mainly to capability uplift skills, which help Claude do something the base model can't do or can't do consistently. The analyst runs his evals without the skill loaded. If the base model starts passing them, that signals the skill's techniques may have been incorporated into the model's default behavior. As Anthropic puts it, "The skill isn't broken; it's just no longer necessary."